Mandatory arbitration under rules that favor the drafter is one of four common dispute clause problems, along with an unusual or remote venue, a jury trial waiver lacking corresponding protections, and no escalation process ahead of formal proceedings. Spotting them is part of a wider check of prevailing party attorney's fees, jury and class action waivers, arbitration rules and seat, litigation venue and jurisdiction, choice of law, and whether disputes go to litigation, arbitration or mediation first. Claude receives this guidance from `/review-contract` in the legal plugin of Anthropic's knowledge-work-plugins repository.